A helpdesk product has a solid set of graded test cases for its live support chat. Lowering effort on the chat passes those tests, so the developer wants to make the same change in the overnight job that tags and summarizes closed tickets, which has no tests.

Under the `/claude-api cost-optimize` workflow, the chat result does not transfer. An eval validates only the traffic class it covers, a traffic class being a distinct workload such as an interactive path or a nightly job. Passing chat tests says nothing about summary quality.

Tradeoff levers exchange cost for intelligence and include budgets, effort, model choice and multi-model architectures. On the uncovered overnight path they are marked "needs an eval before applying", exactly as in a project with no eval. Free wins, such as prompt caching and batch processing, can still be proposed for that job.